**We run both Haiku and Sonnet services. Can Opus advise for both, and what happens to cost?**

Opus is a fit for both in Claude's advisor tool (beta), where your existing model stays on as the executor that does the work and consults a stronger advisor model for guidance. The cost picture depends on the executor:

* **Sonnet on complex tasks:** an Opus advisor keeps total cost similar or lower.
* **Haiku:** an Opus advisor costs more than Haiku alone, but less than switching the executor to a larger model. This suits a Haiku workload that needs a step up in intelligence.

Results are task-dependent, so evaluate each pairing on that service's own workload. The specific executor and advisor versions must also form a valid pair.